# Worked Example: Preparing a Study App for Teenage Users

A small company builds a study app on Anthropic's API. Teenagers will ask it questions directly, which brings the app under Anthropic's guidelines for organizations serving minors. The team works through four items before launch.

**Access.** The app is meant for a particular age group, so the team adds an age verification system. Among the safety measures that Anthropic suggests, this is the one whose job is to ensure that only intended users can access the product.

**Guidance for students.** A writer on the team prepares a short introduction that shows students how to use the app safely and responsibly. Educational resources and guidance for minors are another of the suggested measures, and they address the young user rather than the software.

**Regulations.** One engineer assumes that building on Anthropic's API means Anthropic takes care of legal compliance. That assumption is wrong. The organization itself is responsible for complying with all applicable child safety and data privacy regulations. The Children's Online Privacy Protection Act (COPPA) in the United States is one example of such a regulation, and it is not the only one that can apply. The team therefore works out which regulations cover its app and complies with those.

**Public statement.** Complying is one task, and saying so is another. Compliance with these regulations should be clearly stated on the organization's website or in similar public-facing documentation. The company adds such a statement to its website, where students, parents and schools can read it.

The first two items are technical measures that the team selected for its use case. The last two belong to regulatory compliance.